Anyone can drop a subtitle file into a small translation site built on the Claude API. Most files cover one episode. Last week a visitor uploaded several seasons merged together, and that single request cost more than the rest of the day's traffic. The site sets no limit on what it accepts.

Unbounded user-supplied input is handled with token counting as an ingestion gate. The application counts the tokens in an upload when it arrives and compares the count with a ceiling the developer picks. Input under the ceiling goes on to Claude. For input over it, the site applies its own policy, such as asking for a smaller file.

`max_tokens` addresses a different cost: it is a backstop for long responses. The gate sits on the input side, where the user controls the size.